Testimonials and endorsements need clear and prominent disclosure of three things, according to the Claude for Financial Advisors SEC compliance checklist (rules as of July 2026): whether the promoter, the person giving the testimonial or endorsement, is a client/investor or not; whether cash or non-cash compensation is provided; and material conflicts of interest. The checklist also calls for a written agreement with promoters compensated above the de minimis of $1,000 per 12 months, and the promoter must not be a "bad actor" under the disqualification provisions.